**Q: I set `CLAUDE_CONFIG_DIR`, and Claude Code says my `~/.claude/CLAUDE.md` no longer loads. I thought that file always applied. Can I keep it?**

With `CLAUDE_CONFIG_DIR` set, Claude Code stops loading `~/.claude/CLAUDE.md` and `~/.claude/rules`. It warns with `~/.claude/CLAUDE.md and ~/.claude/rules no longer load here because CLAUDE_CONFIG_DIR is set` or `~/.claude/CLAUDE.md no longer loads`.

Two changes bring them back. First, add this line to the `CLAUDE.md` file in your `CLAUDE_CONFIG_DIR` directory:

```
@~/.claude/CLAUDE.md
```

Second, to keep your rules, make that directory's `rules` folder a symlink to `~/.claude/rules`. In a Unix-style shell, with no `rules` folder there yet:

```
ln -s ~/.claude/rules "$CLAUDE_CONFIG_DIR/rules"
```